Ninety days, written as `2160h`, is how long a server certificate stays valid by default when generated for an MCP tunnel on Claude Platform (research preview). The same period applies to the certificate from `setup init` and to a replacement from `setup renew-cert`. To issue a certificate with another lifetime from either command, pass the desired period to `--cert-duration`.